Tempted to type `test123` and tidy up later, the developer of a hiking-trail description app pauses over the name field while deploying Claude Opus 5.6 in Microsoft Foundry.

The pause is warranted, since a deployment name cannot be changed after creation. A deployment is the model instance that you call through the API, and its name is the value of the `model` parameter in requests. Left alone, the name defaults to the model ID, `claude-opus-5-6`. A custom name such as `my-claude-deployment` takes the ID's place, as in this Python SDK call:

```python
import os
from anthropic import AnthropicFoundry

client = AnthropicFoundry(
    api_key=os.environ.get("ANTHROPIC_FOUNDRY_API_KEY"),
    resource="example-resource",
)

message = client.messages.create(
    model="my-claude-deployment",
    max_tokens=1024,
    messages=[{"role": "user", "content": "Describe a ridge trail."}],
)
```